Gustavo manages laptops for a research group. He wants Claude's sessions to use a particular proxy, but the app keeps handing them whichever one the operating system picks for the inference endpoint.

Claude Code managed settings on the device override that choice in Claude Desktop on 3P, version 1.44121.1 or later. They can be a `managed-settings.json` file or an OS-level Claude Code policy. Gustavo sets `HTTPS_PROXY`, `HTTP_PROXY` or `NO_PROXY` in the `env` block. Those values apply to the agent, the Claude Code engine that runs sessions in the Claude and Code tabs, and take precedence over what the app would have supplied. Precedence is decided per variable, so each one he sets wins on its own.

If these are a device's first managed settings, he includes `parentSettingsBehavior`, or they can replace Claude Desktop's policy, including the sandbox. In existing settings, that key stays as it is.